To continue a conversation on the Claude API without sending all of it again, a client can send just the new messages together with the ID of the previous response. That shorter form applies from the second request onward, since the opening request includes the full conversation and starts a thread. Anthropic calls this mechanism message threads and announced it in public beta on November 2, 2026.